A data team keeps its custom skills, such as a routine for formatting weekly reports, in the `.claude/skills/` folder of its analytics repository. Lena asks Claude in Slack to use the report skill, and it behaves as if the skill doesn't exist.

In Claude Tag, skills stored in a repository's `.claude/skills/` folder apply only in threads that have that repository. Two things make them available: an admin adds the repository to a bundle that applies to the channel, and Lena names the repository in the first message of the thread. Bundles apply only where the New version answers.

If the skill should be available in every channel of a workspace, or across all of Slack, the better route is to add it through a skills repository instead of relying on a single team's project repository.